Whether a dynamic workflow run hits an error or the server declines to start it, a Claude Managed Agents (beta) client hears about it through one event type, `workflow_run.error`. A `null` value in `workflow_run_id` shows that no run came into existence. The details are in `error`, whose `type` and `message` fields match those of `result.error` on `workflow_run.status_ended`, so one piece of parsing code can read both objects.